Medical data can be spread across lab results, prescriptions, clinical notes, scans, PDFs, handwritten letters, and health journals. One Claude marketplace listing says its plugin helps a user securely collect such material, give it structure, and search it, with data from wearables and apps described as coming soon. The plugin making these claims is Health Data Avatar, also written HDA.